**Reading what a tool returned (Python Agent SDK)**

After a tool call succeeds, a Python Agent SDK hook callback for the `PostToolUse` event can read the tool's response from `tool_response`, whose type is `Any`. The same dictionary says which tool ran (`tool_name`), which input parameters it was given (`tool_input`), and which tool use this was (`tool_use_id`, a unique identifier). In `claude-agent-sdk`, this input has the type `PostToolUseHookInput`.

```python
def show_result(hook_input):
    print(hook_input["tool_name"], hook_input["tool_input"])
    print(hook_input["tool_use_id"], hook_input["tool_response"])
```